**Our key has `write:claude_tag`. So any edit to a Bundle goes through, and my pipeline can skip error handling there?**

Keep the error handling. The write scope lets an Enterprise Admin API key make changes, but it doesn't guarantee acceptance. The Claude Tag API (beta, Claude Enterprise only) can refuse a change to a Claude Tag Bundle, the named set of access to your tools that gets attached to a Slack channel or workspace.

Bundles have rules and limits that determine whether the API accepts or refuses a given change. The API can change a Bundle's instructions, GitHub repositories, loaded plugins, service credentials, and allowed or blocked domains. Have the pipeline check the result of each such request, and compare any refusal against the Bundle rules and limits.